**Q: So I've been poking around the earnings-reviewer plugin in Anthropic's financial-services repo, and I can't tell how a draft report justifies its price target. Is there a set layout, and where do peers come in?**

The valuation template in the plugin's earnings-analysis skill handles peers first. A comparable-companies passage sets the company's NTM P/E (price-to-earnings on the next twelve months) against the peer median, then gives a rationale for whether a premium, discount or inline valuation is warranted.

The price target methodology follows. It states the new and prior targets, breaks the target into a percentage-weighted blend of discounted cash flow (DCF), NTM P/E vs. peers and EV/EBITDA, and ends with the implied upside from the current price. The weights are placeholders in the template:

```
Our $XXX price target (prior: $XXX) is based on:
- XX% DCF
- XX% NTM P/E of XX.Xx (vs. peers at XX.Xx)
- XX% EV/EBITDA

Implied upside: +XX% from current price of $XXX
```